Model switching in a Claude chat is possible at any point in the conversation, not just at the start. The newly chosen model applies starting with Claude's next response. A user partway through a chat can, for example, select Claude Sonnet 5.5 by clicking the model name next to the send button, and the following reply comes from Sonnet 5.5.